Every morning, a deal team associate collects replies from email and chat, updates the closing list by hand, and writes a summary for the team. She would like that routine to run without her.

In Anthropic's claude-for-legal corporate-legal plugin, the dataroom-watcher agent integrates with the closing-checklist skill to cover this routine. The agent checks the checklist daily. It pulls any status updates from email or Slack, but only if those are connected. It then posts the "what's blocking" report to the deal team channel.

The report it posts is the skill's Mode 4 output: target close date, item counts, blocking items split into at risk and on track, and a critical path line. Updates the agent supplies go through Mode 3, which finds the item and changes its status and last-updated date, just as it does for an update typed by a user.